**`GIT_SSL_CAINFO` inside sessions and hooks**

`GIT_SSL_CAINFO`, set on a Claude Code self-hosted runner (v2.1.283 or later) that uses Anthropic-managed git, reaches sessions and hooks in different forms. Git inside the session gets `http.sslCAInfo` configuration naming your file in place of the variable. It also gets `http.<url>.sslCAInfo` entries that check Anthropic-managed git against the per-session certificate file, which the runner builds from the system CA bundle and your certificates. A `command` hook starts with the session's environment and gets the same. The `checkout` and `post-session` hooks inherit the variable unchanged. Self-hosted environments are in public beta on Team and Enterprise plans.